A contractor is cleaning up before handing a project back. The cleanup script ran, but one conversation refused to be put away, and she wonders whether running the script a second time could do harm.

With the road trip planner quickstart (`managed-agents/roadtrip-planner` in anthropics/claude-quickstarts), it is safe to re-run:

```bash
./agents/teardown.sh
```

The script works with `claude-lock.json`, the lockfile that records the IDs of the app's Claude Managed Agents resources. An entry stays in that file only while its archive keeps failing.

She also notices that the planner agent's entry is still there. That is deliberate: if a session will not archive, the planner's entry stays too, because listing by the planner's ID is how the next run finds that session.